**Reusing one list across two Claude calls**

*Can I keep a single history variable in C#, grow it after the first reply, slip in a new instruction and send it again?*

You can. With the Anthropic C# SDK, start a `List<MessageParam>` with the user's message and make the first call. Append the assistant reply, the next user message and then a `SystemMessageParam`, the type for a system instruction added mid-conversation. Pass the same list as `Messages` again:

```csharp
List<MessageParam> messages = [new UserMessageParam { Content = "Review process() in utils.py." }];
var first = await client.Messages.Create(new MessageCreateParams
{
    Model = "claude-opus-5-6", MaxTokens = 1024, System = "You are a code reviewer.", Messages = messages,
});

messages.Add(new AssistantMessageParam { Content = first.Content.Select(b => new ContentBlockParam(b.Json)).ToList() });
messages.Add(new UserMessageParam { Content = "Now review the calling code." });
messages.Add(new SystemMessageParam { Content = "From now on, include type annotations." });

var second = await client.Messages.Create(new MessageCreateParams
{
    Model = "claude-opus-5-6", MaxTokens = 1024, System = "You are a code reviewer.", Messages = messages,
});
```

`System` is identical in both requests.